**Q: I assumed WAVE caps the number of questions in every round of /math-proof:siege. Is that correct?**

Only for the early rounds. In the siege skill of the math-proof plugin for Claude Code, a judge writes self-contained questions, called queries, for workers each round. WAVE, default 4, is the maximum number of queries per round before the escalation round, ESC_ROUND. From ESC_ROUND on, the cap is WAVE_DEEP, default 10. With the default ESC_ROUND of 4, rounds 1 to 3 hold at most 4 queries each, and round 4 onward holds at most 10. Both numbers are ceilings, so a round may contain fewer. To limit later rounds, set WAVE_DEEP, for example `WAVE_DEEP=6`, before the problem.